**Q: Does Claude's monthly recap cover every conversation I had that month? I used incognito a few times and asked some questions with my Personal Finance accounts linked.**

No, some conversations are left out, and both kinds you mention are among them. The monthly recap, which shows how you work with Claude each month, excludes incognito chats. It also excludes conversations that used your linked accounts in Personal Finance, and conversations that used a health integration. Anthropic introduces these examples with the word "including", so they aren't presented as a complete list of what is omitted. Work that runs only on your own computer, such as local Claude Code sessions, isn't part of the recap either.